Handing a narrow job to a less expensive worker, or to a specialist with different instructions and tools, is something a Claude Managed Agents (beta) agent can do inside one session. The delegate runs in a session thread of its own, so a developer who wants to watch it can list the threads and stream that one. The set of agents named for this purpose is called the roster, configured as `subagents.predefined_agents` in the `multiagent_20261001` block (not accepted on Amazon Bedrock). The delegating agent may additionally have an advisor to consult mid-turn.